Running an agent's searches concurrently requires a harness that knows those searches only read. On the Claude API, the harness is the developer code that executes Claude's tool calls, and it learns what an action is from the shape of the call. The way to make parallel searching possible is to take the searches out of bash and offer them as dedicated read-only tools, for example `glob` and `grep`, which can be marked parallel-safe.